# How to Set Up a Claude Code Slash Command with plugin-dev

These steps draw on command-development, the skill in the plugin-dev toolkit that covers Claude Code slash commands.

**1. Phrase the request so that the skill activates.** Requests to "create a slash command", "add a command", "write a custom command" or "define command arguments" lead Claude Code to activate it. The same happens when a user asks about "command frontmatter", YAML configuration or "bash execution in commands", needs to "organize commands" or apply namespacing, wants file references in a command, or needs best practices for command development.

**2. Choose a location for the Markdown file.**

- Use `.claude/commands/` for a project command shared with the team.
- Use `~/.claude/commands/` for a personal command of your own.
- Use `plugin-name/commands/` for a command specific to a plugin.

**3. Bring files and bash output into the prompt.** To include the contents of a file, write its path after an at sign, in the form `@path/to/file`. To execute a bash command and include what it outputs, put the command in backticks and place an exclamation mark in front:

```markdown
Current status: !`git status`
```

**4. Control the model and the invocation.** Both settings belong in the frontmatter, the optional YAML block between `---` lines at the top of the file. The `model` field specifies the model and has the example values `sonnet`, `opus` and `haiku`. A command becomes manual-only when `disable-model-invocation` is `true`:

```markdown
---
description: Review code for issues
model: sonnet
disable-model-invocation: true
---

Review this code for quality and potential bugs.
```